**"Open and shared by default" in human-agent teams**

"Open and shared by default" is a rule from Claude Academy's checklist for human-agent teams, and it applies to all the ways a team works. In practice, when a decision is made in a meeting or a direct message (DM), someone posts it the same day. The course states the reason plainly: for an agent, if something isn't written down and accessible, it doesn't exist.